**Validating results or saving state when an Agent SDK agent finishes**

The end of an agent's work is the natural time to check its result or to save the state of the session. For agents built with the Claude Agent SDK, in Python or TypeScript, that logic can live in a hook: a callback that the SDK triggers at a specific stage of the agent loop. The hook event tied to the agent finishing is called `Stop`. Completion of a subagent has its own separate event, `SubagentStop`.